A freight-quoting app written in PHP lets Claude call rate-lookup functions and return each quote in a fixed shape. It worked with the standard `Anthropic\Client`. After the developer swaps in the Amazon Bedrock client, the line calling `$client->beta->messages->toolRunner()` no longer works.

This is a limit of two cloud clients in the Anthropic PHP SDK. Through at least version 1.22.0, `MantleClient` (Amazon Bedrock) and `Foundry\Client` (Microsoft Foundry) have no `->beta` property, which is where the beta tool runner lives. They also don't accept `StructuredOutputModel` classes, the SDK's helpers for structured output.

Both features need a different approach on these clients. The rate lookups should use the manual tool loop, in which the app's own code runs each tool that Claude asks for and sends back the result. The fixed-shape quote should be described with a raw schema in place of a `StructuredOutputModel` class.